**Exceeds context window size (400) with uploaded files**

Exceeds context window size is a 400 error raised when a file from the Files API is larger than the context window, the amount of content the model can take in one request. A successful upload doesn't rule it out: the Files API accepts files up to 500 MB, but using a 500 MB plain text file in a `/v1/messages` request returns this error.